One shared helper handles every paged request in a car-rental company's shell scripts, and it stops looping on a single condition. The developer now points it at Claude cost per claude.ai project, plus the calls that supply project names, and finds that one condition doesn't describe both.

The next page is requested the same way everywhere: repeat the request with `page` set to the response's `next_page` value. The stopping rule differs.

| Request | Stop when |
| --- | --- |
| Usage and Cost Analytics API cost report | `has_more` is `false` |
| Get Chat Project Usage or Get Project Usage (Claude Enterprise Analytics API) | `next_page` is `null` |

The helper should therefore take its stop test as an argument. Switching from cURL to an SDK or the `ant` CLI is the other option, since those can do the paging. Reports by project are in beta for Claude Enterprise organizations with access to project tags.